A market research product lets customers launch a report in which five agents, on different Claude models, investigate competitors. The developer wants each report to cost no more than five dollars and starts writing code to divide that sum among the agents.

A session budget in Claude Managed Agents (beta) is a single cap shared across all of the session's threads, where each thread holds one agent's work. One budget therefore covers the whole report. The amount is given in cents, so five dollars is written as "500".

Two behaviors matter for this product. Each thread's cost is priced at that thread's own served model, so the mix of models is accounted for under the one cap. And as the cap is reached, threads pause independently, so the report's interface shouldn't expect all five agents to pause at the same moment.